At a 3D print shop, `claude-opus-5-6` asks in one turn to save a job file with `write_file` and then send it to a printer. The save fails. The developer's code, running the calls one after another, sensibly never starts the print, and simply leaves that request out of its reply.

Parallel tool use on the Claude API requires an answer for every `tool_use` block, including one the code chose not to run. The skipped call gets a `tool_result` with its `tool_use_id`, `"is_error": true`, and a brief explanation in `content`:

```json
{
  "type": "tool_result",
  "tool_use_id": "toolu_02",
  "is_error": true,
  "content": "Not executed: the preceding write_file call failed."
}
```

This block travels in the same user message as the result for the `write_file` call. Skipped calls of the computer use tool and browser use tool differ, because each of those tools defines its exact text.